**If `/notebook-review` in Claude Code passes on my laptop, I'm running the same checks that claude-cookbooks CI runs, right?**

Right. According to the Claude Cookbooks CONTRIBUTING.md, the repository's slash commands (`/link-review`, `/model-check` and `/notebook-review`) use the exact same validation logic as the CI pipeline. That is their purpose: letting you catch issues before you push. One set of definitions, stored in `.claude/commands/`, serves both local use and CI. You also don't need to install them separately, because they become available automatically when you work in the anthropics/claude-cookbooks repository with Claude Code.